**Questions developers ask about push-based Claude ticket routing**

*What starts the routing in a push-based setup?*
The support ticket system does. Take Zendesk as an example: it sends a webhook event to your routing service, which triggers your code. The service then classifies the ticket's intent with the Claude API and routes the ticket.

*Why would I choose it?*
Web scalability is the reason. Push-based integration is more web-scalable than pull-based integration, the alternative in which your code fetches tickets on a schedule.

*What does it demand from my infrastructure?*
You need to expose a public endpoint. The ticket system initiates the contact, so your routing service must have an address where it can receive the webhook events.

*Is push the simpler option to build?*
No. The pull-based approach is the easier one to implement. Push is the better candidate when scalability matters more to you and a public endpoint is acceptable.

*Where can I begin working on the routing workflow?*
The Claude Console, at https://platform.claude.com/dashboard, is a place to start building and evaluating it.

*Where is there more sample code for classification?*
The classification recipe at https://platform.claude.com/cookbook/capabilities-classification-guide has further example code, and it also gives detailed evaluation guidance.